Several attempts at generating a certificate left an orchard cooperative's developer with a cluttered folder and a doubt: is this private key the partner of this certificate, or left over from an earlier try? The pair is meant for the MCP tunnel in Claude Enterprise that connects Claude to harvest records.

One line compares the public key in the certificate with the public key derived from the key file. Run it with OpenSSL 3 where `tls.crt` and `tls.key` are kept:

```bash
[ "$(openssl x509 -in tls.crt -noout -pubkey)" = "$(openssl pkey -in tls.key -pubout)" ] && echo "key matches"
```

The key check has two conditions: the command prints `key matches`, and no passphrase prompt appears. A prompt means that the check failed, even if the match is printed afterwards. The certificate also needs passing trust and hostname results before it is deployed.